**Telling the error case from the no-error case**

After changing the system prompt on purpose in a Claude Opus 5.5 conversation, so that a thinking block fails the prefix check, how do you read what the Claude API returns? Assume the beta header `thinking-binding-controls-2026-08-01` was sent with `prefix_mismatch_behavior` unset. Neither answer promises anything about later requests, so production code must cope with both. If the request was accepted, the status is 200 and `input_transformations` lists `thinking_mismatch_allowed` entries. If it was rejected, the status is 400 and the message says `bound to a different conversation`.